# How to write a marketplace credential helper for Claude Desktop on 3P

A marketplace credential helper is an executable that prints the credential Claude Desktop on 3P uses to fetch a plugin marketplace. It applies to an entry whose `credentialKind` is `"credentialHelper"`.

**1. Write one helper per credential.** Claude Desktop passes no arguments and doesn't say which marketplace the run is for.

**2. Make it fast and silent.** The helper runs as the signed-in OS user at each fetch and update check. It has to exit with code `0` within 30 seconds and can't prompt. A new session gives an update check only 5 seconds. After a failed run, users stay on the version they have.

**3. Print the credential to stdout.** A bare token becomes the git password for `x-access-token`, which GitHub, GitLab and Azure DevOps accept; a `url` source receives `Authorization: Bearer <token>`. When the host requires a particular username, print two lines, as for Bitbucket Data Center:

```
username=x-token-auth
password=<token>
```

A GitLab deploy token uses `gitlab+deploy-token-N` as the username, and a `url` source gets this pair as HTTP Basic. To send a bearer header, print:

```
authtype=Bearer
credential=<token>
```

**4. Check the proxy.** `HTTPS_PROXY` and `HTTP_PROXY` are set for the marketplace's host. If the server that issues your token needs another proxy, set it inside the executable.

**5. Install it where only administrators can change it,** for example in a folder under `C:\Program Files` on Windows.

**6. Point `credentialHelper` at it.** An entry holds a single path. If device management delivers your configuration, put each operating system's path in that system's profile or registry policy. In the Enterprise Admin Console, use per-group permission policies to give each group of users its own marketplace list.